**My Compliance API polling windows line up perfectly, each `created_at.gte` equal to the last `created_at.lt`. That guarantees I see every activity, doesn't it?**

It doesn't. Clean tiling removes gaps between Activity Feed windows, but an activity can be indexed after you have already closed the window it belongs to. Such an activity never shows up in a later window. Two remedies exist: widen each new window so that it overlaps the previous one by a few minutes, or run a periodic reconciliation pass that queries an older window again. Pick either one, and pair it with deduplication on the activity `id`, because both approaches return activities that you have already stored.